**Q: To list cloud recordings through Zoom's MCP server, a date range is all I have to send, right?**

A date range alone leaves out the one mandatory input. The `zoom-mcp` skill in the partner-built Zoom plugin for Claude marks `userId` as the required parameter of `recordings_list`. The dates `from` and `to` are among the parameters it also accepts, along with `meeting_id`, `trash`, `trash_type`, `page_size` and `next_page_token`. The skill's quick-start call looks like this:

```text
recordings_list
  userId: "me"
  from: "2026-03-01"
  to: "2026-03-06"
  page_size: 10
```

Your OAuth token also needs the scope `cloud_recording:read:list_user_recordings`, which the skill describes as listing all cloud recordings for a user.